`ask-caisey.md`, in the Claude for Financial Advisors plugin, has a template for a held-away check before a meeting. It asks CAISey, CAIS's assistant, how many alternative investment positions a household holds, the total estimated value with the as-of date of each figure, and whether any capital calls are upcoming, with amount and due date. Another template covers one position in a named fund and asks for the account, share class, commitment, called to date, unfunded commitment and NAV, each with its as-of date.